**Monday's run fetched nothing**

A city transit authority's developer maintains a weekly job that gathers transcripts of Claude sessions from planners' computers. This Monday not one request succeeded, and two hundred IDs are waiting. The developer wonders whether to clear them and start over.

They should stay. When every call to the Compliance API local session endpoints, including `GET /v1/compliance/apps/sessions/local`, returns the 404 `Local sessions are not available.`, the endpoints are unavailable to the parent organization. The response does not depend on any session ID, and it can be temporary.

The steps are:

1. Leave the queued session IDs in place.
2. Retry at the next scheduled run.
3. Should the response persist, contact the Anthropic representative and include the `request-id` response header.

Logging the `request-id` value from the failed responses keeps it at hand for step 3.